**Q: I've used the MCP Inspector's web client for a while. I take it mcpdo's daemon has its own encrypted vault for OAuth tokens, separate from the rest?**

It has no separate vault. In Inspector v2, `mcpdod`, the mcpdo background daemon, writes OAuth state and secrets through the same `oauth.json` file and the same secret store as the other Inspector clients, so the usual storage rules apply to it unchanged.

Secrets go to the OS keychain when one exists. Without a keychain, the fallback happens automatically, and the file is plaintext unless you supply a key. For mcpdo that fallback is the shared `secrets.json` file and never the memory store, because its commands and the daemon are separate processes. Setting `MCP_INSPECTOR_SECRET_STORE=memory` explicitly still wins. mcpdo prints the store warning once per `connect`.